**Q: Before we apply the HIPAA configuration in Claude Enterprise: do we keep automated pull request reviews and repository monitoring?**

You lose both for as long as the configuration is applied. Claude Code Review, which reviews GitHub pull requests, is not available under the HIPAA configuration. Claude Security, the managed service that monitors repositories, is not available either.

"Not available" is the strictest status. The feature is off, and an Owner has no setting that turns it on, so the question of coverage under your Business Associate Agreement (BAA) with Anthropic doesn't come up. The HIPAA configuration brings Claude Code (local mode) and Cowork (local mode) under the BAA. These are sessions on a member's own computer, in the terminal, the Code tab of Claude Desktop or Cowork in Claude Desktop.